# Question marks the compiler rejects in a stargazing script

For an astronomy club's newsletter, a member is writing a small Rust program that asks Claude for observing tips. The compiler refuses every `?` in it, because `main` was declared with no return type.

With the Anthropic Rust SDK (in beta), `main` carries the `#[tokio::main]` attribute and returns `anthropic::Result<()>`. Two steps can fail, creating the client and sending the request, and both use `?` before the reply is printed:

```rust
use anthropic::{
    Client,
    types::messages::{MessageCreateParams, MessageParam, Model},
};

#[tokio::main]
async fn main() -> anthropic::Result<()> {
    let client = Client::from_env()?;

    let params = MessageCreateParams::builder()
        .model(Model::ClaudeOpus5_6)
        .max_tokens(1024)
        .messages([MessageParam::user("What can we see in November?")])
        .build();
    let message = client.messages().create(params).await?;
    println!("{}", message.text());
    Ok(())
}
```

The request is async, so it needs `.await` before its `?`. `message.text()` returns the reply's text, and `Ok(())` ends the function.